**Blocked on March 20: wait or act?**

A customer whose linked app reaches its monthly amount on March 20 has two paths. Waiting means that requests stay refused until 00:00 UTC on April 1, the first day of the following month. Acting means raising the amount or removing it, after which service returns once the change applies, in about a minute. The setting responsible is the app's spend cap in Linked billing, which is in beta on Claude Platform.